**Zencoder only put the Claude Code SDK into its main coding agent, correct?**

No. Anthropic's case study says Zencoder integrated the Claude Code SDK across its entire agent suite. That covered three groups. One was the coding and unit testing agents. Another was the specialized agents for tasks like migrations, documentation and team-specific workflows. The third was Zentester, Zencoder's end-to-end testing agent, which uses UI test automation to validate entire user flows.